To read a page or open an email, Claude makes a tool call, and the content comes back as a tool result. That result is where a prompt injection, an instruction hidden by an attacker, would arrive, so Anthropic screens it before Claude acts. A likely attack triggers a warning telling Claude to be suspicious of the content and to ask the user first if needed. The screening in Claude in Chrome is done by trained probes, introduced with Claude Opus 4.5 and later extended to more kinds of attack.